The Research Agent is a You.com feature that uses Claude to deliver comprehensive and contextually relevant information. Anthropic's customer story on You.com calls it a standout feature and quotes the company's CTO, Bryan McCann, on its effectiveness: "Our Research Agent delivers high-quality, comprehensive results...saving me many searches and scrolling through ads and attention-grabbing stuff."